**Ten labels for a web fetch error (Claude Messages API)**

Failures of the `web_fetch` server tool in the Claude Messages API are labeled with one of ten strings. Four start with `url_`: `url_too_long`, `url_not_allowed`, `url_not_in_prior_context` and `url_not_accessible`. Two mention content: `unsupported_content_type` and `content_too_large`. The other four are `invalid_tool_input`, `too_many_requests`, `max_uses_exceeded` and `unavailable`. The string is the `error_code` of a `web_fetch_tool_result_error` object.

```json
{
  "type": "web_fetch_tool_result",
  "tool_use_id": "srvtoolu_05",
  "content": {"type": "web_fetch_tool_result_error", "error_code": "content_too_large"}
}
```